An agency builds writing assistants that other businesses use, and all of the calls to Claude pass through the agency's backend. Hana, the lead engineer, had been pasting the client's name into the prompt text as a crude way to mark whose request each one was.

The Claude Messages API offers a header for this purpose. On `POST /v1/messages`, the optional `anthropic-user-profile-id` header takes a string: the user profile ID that the request should be attributed to. It is meant for cases where you act on behalf of a party other than your own organization, which describes the agency's work for its clients. Hana can drop the name from the prompt and set `anthropic-user-profile-id` to the relevant user profile ID on each such request. Because the header is optional, the calls that the agency makes purely for itself can leave it out.